**The `tunnel-domain` patch and the command that must follow it**

The `tunnel-domain` patch deletes the stored domain from the `mcp-tunnel` Secret on a Helm install of a Claude Enterprise MCP tunnel whose server certificate setup issues:

```bash
kubectl -n mcp-tunnel patch secret mcp-tunnel -p '{"data":{"tunnel-domain":null}}'
```

From that moment until setup passes, new pods can't start. Have the `helm upgrade` command written out and unrun beforehand, then run it immediately after the patch. Argo CD installs skip the preparation and start a full sync right away. If your install has another name, substitute it for `mcp-tunnel`.